**`anthropic.BetaManagedAgentsAgentMessageEventTypeAgentMessage`: two replacements**

`anthropic.BetaManagedAgentsAgentMessageEventTypeAgentMessage` was a one-value enum constant that Claude Go SDK v2 (API version `2026-10-21`) removes. In a check on a response, the string takes its place:

```go
switch event.Type {
case "agent.message":
}
```

In declarations, a variable, field or parameter of yours that named a removed enum type switches to the field's new type from the `shared/constant` package, such as `constant.AgentMessage`. Calling `constant.ValueOf[constant.AgentMessage]()` yields that type's value.